The chief technology officer of a travel company notices that what the business needs from its AI automation changes from one season to the next. He wants to know whether his team will get ahead of competitors by committing to a simple setup or to an ambitious one.

According to Anthropic's guide "Building effective AI agents", the advantage lies in moving between the two. Its closing chapter states: "The organization that can rapidly iterate between simple and complex approaches as business requirements evolve is the organization that can win." The approaches that the guide covers run from single-agent systems for focused tasks to multi-agent architectures for complex, multi-domain challenges. For the travel company, the capability to build is the speed to shift along that range when requirements change. Whichever approach is in use, the guide calls for modular designs, comprehensive observability and clear success metrics tied to business outcomes.